At a nonprofit, the fundraising team has called Claude through its Google Cloud project for a month. The volunteer-scheduling team now wants the same thing in a second project, and Renata, the administrator, is preparing to sign up all over again.

She can skip that part. The Google Cloud Marketplace subscription for Claude Models on Google Cloud (Anthropic managed) is made once. To add another project, Renata repeats the "Set up your account" steps from the docs in that project, starting from step 2. Those steps end with copying the workspace ID, which starts with `wrkspc_`, and she passes it on to the scheduling team's developers. If a step fails, the docs have troubleshooting guidance for account setup. Developers who will call Claude in the second project need `roles/claude.user` on that project.